**When an SDK agent is not like Claude Code**

Agents that do non-coding work, or that differ from Claude Code in where their output appears, who they present themselves as, or what permissions they run under, need instructions written for their own situation. The Claude Agent SDK supports this by sending exactly the developer's text as the system prompt, with nothing added. The cost is that any tool guidance and safety instructions the agent still requires must be written in by the developer. This option is the custom system prompt string.